**`tool_choice: none` on the capped round**

`tool_choice: none` is what the commerce-agents reference agents from Anthropic send on the capped last round of a turn. According to the commerce-prompt-caching skill, this setting misses only the messages span of the prompt cache; the system and tool spans still hit. The turn loops skip the rolling cache marker, the breakpoint normally placed on the newest persisted message, on that round.

```
tool_choice: none
```